Developers who want their Python requests to use a newer Claude API version need to change the package they have installed. Each major release of the Anthropic Python SDK stays with the API version that was current on its release, so a minor update within it does not bring a newer one. The step that does is upgrading the `anthropic` package to a new major version.